**I'm new to DevExpress. My Blazor page needs a donut chart now and a financial chart later. What helps with that, and which components are involved?**

Use the `devexpress-blazor-charts` skill from the DevExpress Blazor Components plugin in the Claude marketplace. It generates and configures DevExpress Blazor Charts, meaning the `DxChart`, `DxPieChart` and `DxPolarChart` components. Both of your chart types are among the common ones it handles: line, bar, area, pie, donut, scatter, bubble and financial. Beyond the chart type itself, the skill covers data binding, axes, series and labels.